`eager_input_streaming` turns off server validation

`eager_input_streaming` is a per-tool setting in the Claude API that streams a tool's input as it is generated. Once it is enabled, the server no longer validates that input. The Python SDK parses the streamed JSON with a tolerant parser, which can return a silently truncated object when the JSON is malformed. An application therefore validates the parsed input itself before running the tool. In a tool definition the setting is this entry:

```python
"eager_input_streaming": True,
```